**Q: I assumed that signing a Claude Enterprise member out through the Admin API only affects web sessions, so apps like Claude Code stay authorized. Right?**

That assumption is wrong. The beta request `POST /v1/organizations/users/{user_id}/sign_out` also ends the OAuth tokens that were issued to the member for your organization. It doesn't matter which app holds a token: Claude Code and third-party apps are both covered, and each of those apps must sign in again.

On timing, a token almost always stops working immediately. The upper limit is one hour, so in the worst case an app keeps its access for up to an hour after you send the request.